`@beta_async_tool` is the decorator for defining tool runner tools when using the async client of the Anthropic Python SDK. The tool runner is the beta helper that runs tools when Claude calls them. This decorator takes the place of `@beta_tool`, and the function beneath it is declared with `async def`.

```python
@beta_async_tool
async def calculate_sum(a: int, b: int) -> str:
    """Add two numbers together.

    Args:
        a: First number
        b: Second number
    """
    return str(a + b)
```